**Q: Is there a way to let Claude work with the notes I keep in Wander?**

Yes. Wander.md is a plugin listed in the Claude marketplace, at claude.com/marketplace/plugins/wander-md, and it can be added to Claude from that page with the "Add to Claude" link. The listing sums up its purpose in one line: "Search, read, create and edit notes in Wander." So the plugin covers both directions of note work, finding and reading what is already in Wander as well as writing new notes and changing existing ones.